**I want separate counters for "catalog has no such tool" and "the lookup itself broke." How can my code distinguish them with the Claude API's tool search tool?**

Read the `type` field inside the `content` of the `tool_search_tool_result` block. A search that ran properly but matched nothing is not an error. Its content keeps the normal type, and the list of discovered tools is empty:

```json
{ "type": "tool_search_tool_search_result", "tool_references": [] }
```

A search that failed during execution has content of type `tool_search_tool_result_error` instead, along with an `error_code` and an `error_message`. Increment your first counter when the type is `tool_search_tool_search_result` and `tool_references` is empty. Increment the second only when the type is `tool_search_tool_result_error`.